A RAG-enabled Claude project, one using retrieval augmented generation, feels similar to a regular project. Users can upload documents, images, and other files as usual, ask questions about project knowledge, reference specific documents or information, and add or remove content at any time. The main difference is that Claude is seen using a project knowledge search tool when it needs to find relevant information. RAG is available on Pro, Max, Ultra, Team, and Enterprise plans.